**Claude effort levels: just low, medium, high?**

There are five. In ascending order, the effort values in the Claude API are `low`, `medium`, `high`, `xhigh` and `max`, so two levels sit above `high`: first `xhigh`, then `max` at the top. Effort determines how many tokens Claude spends on a response, and you pass one of these strings in the Messages API's `output_config` parameter, as in `output_config={"effort": "xhigh"}` with the Python SDK.

One condition applies: the set of levels depends on the model. Some Claude models lack `xhigh` or `max`, so check your model before using those two values.